A developer building a warehouse-scheduling assistant on Claude Managed Agents wants to choose where the model does its processing. She wants one location as the norm for the agent, and a way to pick another for an occasional run without creating a second agent.

The setting for this is `inference_geo`, the data residency control that determines where model inference runs for a Managed Agents agent. It belongs inside the `model` object, and she sets it there when she creates the agent. For the occasional exception, she can override the value for a single session. This control was added on August 7, 2026. The available geos and their pricing are listed under Data residency on Claude Platform, so she should check them before picking a value.